**June 2026 client and stream changes for Google Vertex in TypeScript**

Partial JSON input for tools, as it arrives in a stream, began to be parsed lazily by Anthropic's TypeScript package for Google Vertex on 2026-06-18. That was version 0.18.0 of the Anthropic TypeScript Vertex SDK. A team that wants to use middleware with the client should look to an earlier release, version 0.17.0, which introduced it on 2026-06-05.